**Live demo tomorrow. Can I show the audience an approval without switching to a script?**

*The agent runs on Claude Managed Agents with `bash` set to `always_ask`. I'd like to see the pending command and answer it on the spot.*

Run this command:

```bash
ant beta:sessions connect
```

It connects to a Claude Managed Agents (beta) session from your terminal and displays the tool call that is waiting. When you allow or deny the call, it sends the `user.tool_confirmation` event for you, the same event that application code would send to answer a paused call.

An allowed `bash` call then runs, while a denied one doesn't and the agent is told it was rejected. If your demo includes custom tools, your application still has to run the allowed ones and send their results.